**Why `iam.amazonaws.com` works and `ec2.amazonaws.com` doesn't**

Neither `iam.amazonaws.com` nor `ec2.amazonaws.com` names a region, yet Claude Tag can sign a request only to the first. Region-less hostnames are supported for S3 and for a fixed set of services, among them IAM, STS (`sts.amazonaws.com`), Route 53, CloudFront, and Organizations. EC2 is outside that set, so a call to its region-less host stops before AWS sees it. The limit comes from Agent Proxy, which does the signing for a custom connector whose credential type is **AWS SigV4**.